The spinner token count in Claude Code is a number that can appear at the end of the line beside the spinner while Claude works in the main conversation. It follows an elapsed time, as in `Deciphering… (10m 27s · ↓ 5.5k tokens)`. The figure is live and approximate, and it tallies the output that the current turn has produced up to that moment. Its arrow points down whenever output is arriving or tools are running.